# Scenario: a plan that a list of strings cannot express

A developer wants Claude to find the failing tests in each package of a repository, investigate only the packages that have failures, repeat until none remain unexplained, and merge everything into one report. The starting point is Anthropic's Python orchestration mode example (model `claude-opus-5-6`), where the model hands parallel work to a Workflow tool.

That tool receives its plan like this:

```python
case "Workflow":
    output, is_error = run_workflow(
        self.model, block.input.get("subtasks", [])
    )
```

The `subtasks` input is normalized into a flat list of strings, and each string becomes one subagent prompt. The developer's plan, however, contains a branch ("only packages with failures"), a loop ("repeat until") and a reduce step ("merge").

The usual production answer is **sandboxed orchestration scripts**. The model emits a short orchestration program that contains the branching, loops and reduce steps, and the harness executes that program inside an isolated interpreter.

A plan that loops makes a second addition relevant. The example's `MAX_TOTAL_SUBTASKS` bounds one Workflow call only. **Budget enforcement** instead keeps a running total of subagents launched across the entire session and refuses any launch beyond a hard cap, which stops a runaway plan from exhausting the quota.

These are two of the three additions that a harness for real workloads typically makes, and each targets a different part of the example:

| Addition | Part of the example it upgrades |
|---|---|
| Sandboxed orchestration scripts | The flat list of subtask strings |
| Durable journaling | The local JSON file |
| Budget enforcement | Subagent limits that apply to each Workflow call separately |